**Quick one: curl command for listing a Workspace's members on the Claude API?**

Set `WORKSPACE_ID` to the ID of the Workspace and `ANTHROPIC_API_KEY` to your API key, then run:

```bash
curl https://api.anthropic.com/v1/organizations/workspaces/$WORKSPACE_ID/members \
    -H 'anthropic-version: 2026-10-21' \
    -H "Authorization: Bearer $ANTHROPIC_API_KEY"
```

This calls List Workspace Members, a `GET` endpoint among the Claude API's beta organization endpoints. The key travels in the `Authorization` header as a Bearer token, and the `anthropic-version` header is set to `2026-10-21`. Since the command adds no query parameters, the response uses the default page size of 20 members, returned in the `data` array.